**Q: Egress from our cluster is locked down. Ports and tools needed for MCP tunnels via Helm?**

Deploying MCP tunnels (research preview on Claude Platform) with the Anthropic Helm chart needs outbound connectivity from the cluster to two destinations:

| Destination | Port | Protocol |
| --- | --- | --- |
| `api.anthropic.com` | 443 | TCP |
| The tunnel edge | 7844 | TCP and UDP |

Check that your rule for port 7844 covers UDP as well as TCP. For tooling, you need a Kubernetes cluster that you can deploy to with `helm` and `kubectl`. Installing without programmatic access also uses `openssl` 1.1.1 or later.